**Why a dog-training bot reasons about "thanks"**

"Thanks!" is the most common message sent to a dog-training chat service, and Claude Opus 4.5 thinks before replying even to that. The developer also notices that the amount of reasoning swings from turn to turn, and had assumed the configured 6,000 tokens was a firm ceiling.

Both observations match how extended thinking works on the Messages API. With `thinking={"type": "enabled", "budget_tokens": 6000}`, Claude Opus 4.5 thinks at the opening of each assistant turn, however easy the request is. The `budget_tokens` value is a target rather than a cap, and Claude may finish far below it.

For a firm ceiling, rely on `max_tokens`, the one hard limit, and keep it above the budget. Actual use appears in `usage.output_tokens_details.thinking_tokens`. Extended thinking is deprecated, and Claude 4.7 and later models return a 400 error for it.